**Blocking user-defined MCP servers without listing managed ones**

An organization running Claude Desktop on 3P may want Code sessions to skip the MCP servers that users add through `claude mcp add`, `~/.claude.json` or a project's `.mcp.json`, while having no servers of its own in `managedMcpServers`. The key that does this is `strictPluginOnlyCustomization`, set to `["mcp"]`. The order of rollout matters: all devices need Claude Desktop 19.56994.0 or later first, since older versions can react to the key by turning off other settings.